# Decision guide: which Claude Code usage analytics view answers your question?

Claude Code usage analytics report how an organization uses Claude Code. Confirm access first, then match your question to a view on the **Usage** tab.

**Do you have access?** If you are on an individual Pro, Max, or Ultra plan, the feature is unavailable to you at this time. It is open to Owners and Primary Owners on Team plans and to the Admin, Billing, and Developer roles in the API Console. On Enterprise plans it is open to Owners, Primary Owners, and Admins, and it requires a Chat + Claude Code seat (usage-based plans) or a Premium seat (seat-based plans).

**"Are the suggestions worth anything to our teams?"** Look at the suggestion accept rate, the share of Claude Code suggestions your team accepts. This code acceptance rate indicates whether developers see value in what Claude Code proposes.

**"The rate disappoints us. What now?"** Consider offering your teams extra training in how to prompt effectively.

**"Who could use a hand?"** Open individual usage, which pairs each member's email address with their accepted lines of code for the current month. Monitoring it helps you pick out colleagues who might gain from more support.

**"Will our seats cover the busiest stretches?"** Follow activity trends, the daily record of active users and sessions. They help you see when the team works with Claude Code most effectively and make sure enough seats are allocated when usage peaks.